The idea that an AI system can serve as a learning partner is one that Anthropic holds about Claude, and the company has said where it intends to act on it. On August 20, 2026, Anthropic called Claude a potentially "tremendous" partner for learning and admitted that "there's still a lot of work ahead of us" before the vision is fully realized. The place it named for those big plans was Claude Academy, its educational offering at academy.claude.com.